Passing the upload checks gets a plugin created in a Claude Enterprise organization, but says nothing yet about its scan result. Those checks are the upload requirements (a violation yields `400`) and a 200 MB ceiling on the request body (exceeding it yields `413`). Where content scanning is enabled, the scan is still running when the Plugins API replies, and its verdict arrives asynchronously. The reply to `POST /v1/organizations/plugins` then contains:

```json
"content_scan": { "status": "processing", "assessment": null, "reason": null }
```